Doing less is the correct approach to beta headers on memory store calls in Claude Managed Agents, a beta feature of Claude Platform. A developer who adds `managed-agents-2026-04-01` by hand gets a 400, because the Anthropic SDK has already attached another header and memory store requests reject the pair. That other header is `agent-memory-2026-07-22`, the dedicated header of Memory Stores, which the SDK sets by itself across `client.beta.memory_stores.*`.